The React Native "Common Issues" guide in the Zoom plugin for Claude (anthropics/knowledge-work-plugins) treats a failed session join in a Zoom Video SDK app as a reason to inspect the token and the startup order. For the token, a JWT (JSON Web Token), it recommends validating the format, the expiry and the claims. For startup order, it says to ensure that SDK init and provider setup have completed before the app makes the join call.